The `extraKnownMarketplaces` setting in Claude Code is an object whose keys are plugin marketplace names. Each name maps to another object that contains a `source` object, describing where the marketplace comes from, and optionally an `autoUpdate` Boolean. By default the setting is unset.

```json
{
  "extraKnownMarketplaces": {
    "acme-tools": {
      "source": {
        "source": "github",
        "repo": "acme-corp/claude-plugins"
      },
      "autoUpdate": true
    }
  }
}
```